Strict tools, meaning custom tools declared with `strict: true`, are capped at 256 per request on Claude Opus 5.6. The cap on Claude 5.5 and earlier models is 20. Claude Opus 5.6 also does not apply the limits on optional parameters and union-type parameters. The other JSON Schema limitations remain in force; for example, every object in a strict tool's `input_schema` must set `additionalProperties: false`.